**Q: My agent has a big orchestrator model that farms small jobs out to helpers. Which Claude model should the helpers run on so the bill and the wait both stay low?**

Use Claude Haiku 5.5. It is the fast, low-cost model in the Claude lineup, aimed at high-volume work where latency matters, and sub-agent tasks like your helpers are one of its intended uses. The same goes for classification, routing requests to the right handler, and extracting fields from text. Claude Haiku 5.5 is the current Haiku and succeeds Claude Haiku 4.5, so it is the model to pick when you simply want "Haiku". If the helpers already have code written for Claude Haiku 4.5, review it first, because several request features break on Claude Haiku 5.5.